**Briefing: Claude Code on Amazon Bedrock and Vertex, 1.0.86 to 2.0.8**

Teams that ran Claude Code through Amazon Bedrock or Vertex received some changes on a different schedule from other users. This briefing covers default models, model aliases and diagnostics.

*Default Sonnet model.* Claude Code 1.0.88 moved the Bedrock default Sonnet model to Sonnet 4. Version 2.0.1 skipped the Sonnet 4.5 default model setting change for both Bedrock and Vertex. In 2.0.8, the Bedrock default Sonnet model was updated to this ID:

```
global.anthropic.claude-sonnet-4-5-20250929-v1:0
```

*Aliases.* A model alias is a short name such as `opus`, `sonnet` or `opusplan`. Two environment variables that control these three aliases, `ANTHROPIC_DEFAULT_SONNET_MODEL` and `ANTHROPIC_DEFAULT_OPUS_MODEL`, first appeared in 1.0.88. The input passed to the status line gained an `exceeds_200k_tokens` value in that release as well.

*Context diagnostics.* The `/context` command was added in 1.0.86 so that users could debug context issues on their own. It was enabled for Bedrock and Vertex in 1.0.126. Its counting of thinking blocks was fixed in 2.0.8.

*Endpoints and proxies.* Vertex global endpoints became usable with 1.0.94, for supported models only. One release earlier, 1.0.93 added general support for `NO_PROXY`, an environment variable that bypasses the proxy for the hostnames and IPs it names.

*Also in 1.0.94.* The release added `/todos`, which lists the current todo items, and extended `/memory` so that every imported memory file could be edited directly.